Two fields describe an additional plugin marketplace in a Claude Code settings file: a `source` object, and an `autoUpdate` Boolean that may be left out. They sit inside an object filed under the marketplace's name, so several marketplaces appear as several named entries of one object and not as items of an array. That name-to-entry mapping is the value of `extraKnownMarketplaces`, a key that has no value until someone sets it.